A school's IT administrator scripts a Model Context Protocol (MCP) server that lets teachers tick several rooms. The rooms are stored as codes, and teachers should see readable names.

This is a titled multi-select enum: several choices, each with a display name. In the meta-schema proposed by MCP SEP-1330 (created 2025-08-11), `TitledMultiSelectEnumSchema` requires `type` (constant `"array"`) and a top-level `anyOf`. It allows optional string `title` and `description` and sets `additionalProperties: false`. This schema fits that definition:

```json
{
  "type": "array",
  "title": "Rooms",
  "anyOf": [
    { "const": "R101", "title": "Science lab" },
    { "const": "R204", "title": "Library" }
  ]
}
```

The placement differs elsewhere in the same proposal, whose multi-select example with titles nests `anyOf` inside `items`. He should settle the question with the current MCP specification and its changelog, because SEP-1330 is Final and is preserved only as a record of the accepted design.